**Q: I came across something called Firetiger in the Claude plugin marketplace. What is it for?**

Firetiger is a plugin for Claude Code that handles Firetiger observability workflows and MCP-powered investigations. It connects Claude Code to Firetiger's MCP-powered platform, and through that connection you can do three things without leaving your editor: monitor your applications, investigate production issues, and query telemetry data such as traces, logs and metrics. The marketplace listing describes this as bringing autonomous observability workflows directly into Claude Code. You operate the plugin through slash commands, and `/firetiger:setup` is the one that onboards a project.